**The wrong PDF was uploaded**

A script sent last year's price list to the Claude Files API by mistake. Stored files can't be modified or renamed, and they stay until deleted or until their `expires_at` time arrives, so the fix is to upload the correct document and remove the old one from the workspace. Removal can't be undone, so the ID should be checked first. In the Python SDK the removal is one call with the unwanted file's ID:

```python
client.files.delete(file_id)
```